**Q: New to Claude Code here. What does a /goal command look like in practice, and how do I turn one off if I change my mind?**

Type `/goal` followed by a description of the finished state, which becomes the completion condition:

```
/goal all tests in src/billing pass, and the type checker reports zero errors
```

Claude then works across turns until a fast evaluator confirms that condition. This example works because test results and type checker output appear in the transcript, which is the only thing the evaluator reads. To cancel the goal, run:

```
/goal clear
```